The **Policy for new workspaces** in Enterprise Frontier Safeguards (beta, Claude Platform) depends on resources that already exist. Register a customer-managed key before the policy requires a key, and add a bucket before the policy requires a bucket. If the order is reversed, no one can create a workspace that keeps Sealed Safety Data, which is the prompts, responses and model reasoning encrypted in Anthropic's format.